`sc-theme-reviewer` is an agent in StoreConnect Agent Skills, a plugin in the Claude marketplace. It carries out a read-only audit of a StoreConnect storefront or theme, and the audit runs in a separate context. The agent follows the `storeconnect-theme-review` skill, verifies its findings against source, and changes nothing.